**I'm writing a type definition for what comes back when I create a user profile on the Claude API. What are the top-level fields?**

In Anthropic's example for the beta Create User Profile endpoint (`POST /v1/user_profiles`), sent with `anthropic-version: 2026-10-21` and no user-profiles beta header, the response has twelve top-level fields: `id`, `access_type`, `created_at`, `enforcement_actions`, `enforcement_status`, `external_user_details`, `metadata`, `name`, `policy_attestations`, `programs`, `type` and `updated_at`.

Older beta headers change that list. With `user-profiles-2026-09-04` and earlier, `enforcement_status` and `programs` are absent, and `trust_grants` is served instead of `programs`. The legacy `user-profiles-2026-03-24` and `user-profiles-2026-08-18` headers also drop `external_user_details`.